**The `ant apply` workflow**

With `ant apply`, agent and environment definitions for Claude Managed Agents (beta) live as files under version control, and the command syncs them. This is the approach recommended for most users. The command belongs to the CLI, which is not a separate system: the CLI and the SDKs both drive the same underlying Managed Agents API endpoints.

```
ant apply
```